Refusing a tool call from the surrounding loop is not possible in this part of the Claude API's Go SDK. The requested tools always execute, and both the assistant message and the tool results are added to the conversation automatically. Modifying `runner.Params` shapes only the requests that come afterward. The component that behaves this way is `BetaToolRunner`, the beta tool runner in the `toolrunner` package.